Steering, in Claude Managed Agents (beta), means sending a `user.message` while an outcome (a task graded against a rubric) is in progress, in order to nudge the agent's direction. It is permitted and never required. A message that merely says "keep going" should not be sent, because the agent continues on its own until a terminal result. Steering returns a 400 while the session is paused at `budget_reached` or waiting at `requires_action`, although async tools usually let the message through at `requires_action`.